**Case study: moving legacy support prompts from Opus 4.8 to Opus 5.5**

In "Reducing cost and improving performance with Claude Platform" (Lance Martin, September 8, 2026, later updated for Opus 5.5), Anthropic described a migration test on a customer support benchmark. The team took a clean prompt and planted one anti-pattern at a time, producing six legacy prompts. An anti-pattern here is a prompting habit that hobbles a frontier Claude model and can raise costs. Results were averaged across the six.

**Step 1: change only the model ID.** Moving from Opus 4.8 to Opus 5.5 reduced cost by around 18%, because input tokens and prompt cache reads are cheaper on Opus 5.5 than on Opus 4.8.

**Step 2: audit the prompts.** The team ran this Claude Code command once per prompt:

```
/claude-api prompt-audit
```

The audit removed the anti-patterns and cut cost by an additional 9%, since extra tool calls and duplicated reasoning disappeared. Anthropic illustrated that waste with Opus 5: the verification ritual "verify twice" duplicated the order lookup on every refund, and the emphasis booster "be maximally thorough" became dozens of unneeded knowledge-base searches.

**Why accuracy also rose.** Accuracy went up by around 2 percentage points, which Anthropic traced to three causes. A retired thinking setting had made the API reject every routing request outright. Contradictory refund rules had led Opus 5.5 to withhold four refunds it owed while it asked the customer to confirm. A manual scratchpad had collided with Opus 5.5's built-in thinking, so that on three tickets the model wrote the tool call inside its reasoning and never executed it.